# Timeline of an Automatic Raise on a Spend Limit

In the Anthropic Terraform provider, the `anthropic_beta_spend_limit` resource caps metered spend for one scope and period. Its read-only `auto_raise` attribute tracks an automatic raise, which only a Claude Enterprise member's per-user limit can have. A raise passes through these stages.

1. **No raise.** While the limit has no automatic raise, `auto_raise` is `null`.

2. **Automatic approval.** The member's spend-limit increase request is approved automatically, and this sets the raise. The nested `spend_limit_increase_request_id` holds the tagged ID of that request, in the form `slir_...`.

3. **The raise is active.** What happens next depends on any writes made before the revert, whether through the API or in claude.ai. Setting the same amount changes nothing: the raise stays and the limit still reverts. Setting a different amount ends the raise permanently. In that case `auto_raise` becomes `null` and the limit is not reverted, even if the raised amount is written again later.

4. **Expiry.** The raise expires at `expires_at`, an RFC 3339 datetime equal to the start of the limit's next period.

5. **The gap after expiry.** The limit keeps the raised amount until Anthropic reverts it some time later. During this gap, `expires_at` shows a moment in the past.

6. **Revert.** The nested `reverts_to` attribute states the outcome. Either the member's earlier per-user amount is restored, or this limit is removed so that an inherited one applies again.

7. **A later period.** An automatic approval in a later period can start a new raise on the same limit.